Omni Analytics lists built-in security and content management among its capabilities in the Claude Marketplace. On the security side, Omni says every query runs with the user permissions defined in the organization's data model. On the content side, dashboards and apps that have been imported to Omni can be centrally managed. Omni is an AI analytics platform powered by Claude.